**Does Claude fetch the rulebook pages itself?**

Two developers of a board-game rules assistant disagree. One believes that the model goes off and finds the relevant rulebook passage. The other says that their own code has to find it and paste it in.

Both designs are forms of retrieval augmented generation (RAG), in which information from an external knowledge base is retrieved at runtime and passed into the model's context window with the query. In RAG, the model does not necessarily retrieve the data, so the second developer's version, where the application does the lookup, qualifies. The first developer's version is possible too, but it has a condition: the model can retrieve through tool use with a retrieval function.

To let Claude do the lookup, the team supplies its rulebook search as a retrieval function through tool use on the Claude API.